How can a developer learn which conversations in a Claude batch had their history altered before a thinking block? Left alone, the Message Batches API drops blocks that fail preserved thinking's prefix check, or on some models can let them through. Asking for failure instead makes each affected item resolve as `errored`. The value that does this is `"error"`, set on `prefix_mismatch_behavior` inside the item's `params.thinking`, under the beta `thinking-binding-controls-2026-08-01`:

```json
{
  "params": {
    "thinking": {
      "type": "adaptive",
      "block_binding": {"prefix_mismatch_behavior": "error"}
    }
  }
}
```